Granting someone **Can view** or **Can manage** will not fix a 404 that began when an organization's Security posture page in claude.ai was turned off. The error lasts until the page is turned on, which an **Owner**, a **Primary owner**, or a member with a custom role carrying **Owner access** can do. Member access to the page is never consulted in answering these calls. The component that behaves this way is the Compliance API, and the 404 comes from its Security posture endpoint.